`CMA_SERVER__API_KEY` is the entry in the quickstart stack's `.env` file from which clients of self-hosted Claude Managed Agents get the server API key. Change to the directory containing `.env`, then export the key along with the stack's address:

```bash
export ANTHROPIC_BASE_URL=http://127.0.0.1:8400
export ANTHROPIC_API_KEY=$(grep '^CMA_SERVER__API_KEY=' .env | cut -d= -f2)
```

The SDK and the `ant` CLI read both variables. A Kubernetes deployment needs the same two variables set, and its port-forward has to stay running.